**Q: I keep some crypto on Coinbase. Is there a way to just look at my account from inside Claude, and what would I actually see?**

A: Yes. The Claude marketplace on claude.com lists a Coinbase connector, an add-on that links your Coinbase account to Claude so you can view it there. The listing sums it up as "View Coinbase balances, orders and market data." On the account side, you can check your balances, your portfolios, your past orders and your fees. On the market side, you can look up products and market prices. The listing page has an "Add to Claude" button for adding it. Access is read-only, so the connector is for viewing.